A derivative of Lora cannot present "Lora" to users as its primary font name without explicit written permission from the Copyright Holder, because Anthropic's anthropics/skills notices list "Lora" as a Reserved Font Name, one specified as reserved after the copyright statement. Only the primary name shown to users is restricted. The rule that keeps reserved names off Modified Versions in this way is Condition 3 of the SIL Open Font License Version 1.1.